Organization activity summaries in the Claude API reach back no earlier than 2026-01-01, and every request has to say which day the series begins on. That first day is counted in the range and is given as a UTC date in YYYY-MM-DD form, for example `2026-09-01`. The value goes in `starting_date`, the mandatory query parameter of Get Activity Summaries (`GET /v1/organizations/analytics/summaries`), a beta endpoint that needs a Claude Enterprise plan and a `read:analytics` API key.